**A user ID that arrives from the chat app**

Priya maintains a server that lets an AI assistant reschedule clinic appointments. When it pauses to ask the person a follow-up question, the connected app passes along a user ID, and her code simply loads that person's bookings.

That pause-and-ask flow is elicitation in the Model Context Protocol (MCP): a server requests more information from the user through the client. The 2026-07-28 MCP specification says servers MUST NOT rely on client-provided user identification without server verification, because such identification can be forged. Whoever controls the client could supply someone else's ID.

Priya should stop treating the supplied ID as proof and verify the identity on the server. Servers SHOULD follow MCP security best practices here, and the specification's non-normative example of a correct approach is relying on MCP authorization to identify the user.